**Text Completions API: removal in Claude API version 2026-10-21 tooling**

Text Completions is a legacy API of Claude Platform. As part of the migration from API version `2023-06-01` to `2026-10-21`, it is taken out of four SDKs (TypeScript, Go, Java, and Ruby) and out of the `ant` command-line tool. Newer models and newer features have no support for it. Code that called Text Completions through any of those clients should be rewritten against the Messages API.